**Does changing models count as editing the conversation?**

A developer who moves a running Claude API conversation to another model might expect replayed `thinking` blocks to be treated as if the history had been altered. They are not. The prefix check looks for changes to the conversation ahead of a block, using the conversation record in the block's `signature`, and the request's choice of model is no part of that record. A switch with no accompanying edit cannot trip the prefix check. The setting excluded from the record is the request's `model` field.